**Output size attributes on `claude_code.hook_execution_complete`**

On Claude Code v2.1.280 or later, the `claude_code.hook_execution_complete` OpenTelemetry event includes five attributes about hook output:

* `stdout_chars`: total stdout characters across the matching hooks that succeeded
* `additional_context_chars`: total characters of `additionalContext` returned by the matching hooks
* `system_message_chars`: the same total for `systemMessage`
* `initial_user_message_chars`: the same total for `initialUserMessage`
* `num_outputs_persisted`: how many hook outputs went over the 10,000-character cap and were saved to a file by Claude Code